The `/cold-start-interview` skill of Anthropic's corporate-legal plugin (anthropics/claude-for-legal) includes a write step after Part 0, the opening questions on role, integrations and practice setting. It tells Claude to write `## Who's using this`, `## Available integrations` and `## Outputs` immediately after the config's first section, following the template. Those three sections drive the choice of work-product header and the feature-fallback behavior for every skill in the plugin.